**Two different id prefixes showed up in one Claude response, `srvtoolu_` and `toolu_`. What am I looking at?**

That is a mixed `tool_use` response from the Messages API. Claude called a server tool, which the API runs, and a client tool, which your code runs, in one group of parallel tool calls:

```json
{
  "stop_reason": "tool_use",
  "content": [
    {
      "type": "server_tool_use",
      "id": "srvtoolu_01HxbWnMRmbWyMfUtJKC45rA",
      "name": "web_search",
      "input": { "query": "example article" }
    },
    {
      "type": "tool_use",
      "id": "toolu_01PjgRJLbXrXEMZwDNYLnBqk",
      "name": "run_command",
      "input": { "command": "uname -a" }
    }
  ]
}
```

Here the `server_tool_use` block is the web search and the `tool_use` block is your `run_command` tool. The API returned the response without running the search so that your client tools go first. The search stays waiting until you send the `run_command` result.